A fleet-tracking startup prototyped its driver-message tagger on the Claude API with reasoning switched off. Production may land on AWS, Google Cloud or Microsoft's platform, and the lead engineer has started sketching a per-cloud lookup table for which off value to send.

The table needs a model column only. Turning off thinking is stable on the Claude API, Amazon Bedrock, Amazon Bedrock (bedrock-runtime), Claude Platform on AWS, Claude Models on Google Cloud (both Anthropic managed and Google managed) and Microsoft Foundry. Every one of them follows the same rule for `thinking.type`:

| Model | Value | Effort |
| --- | --- | --- |
| Claude Sonnet 5.5 | `between_tools` | `high` or lower |
| Claude Haiku 5.5 | `disabled` | `high` or lower |
| Claude Opus 5 | `disabled` | `high` or lower |

The setting belongs to the Messages API; in Managed Agents, thinking is always on.